Most of the tokens in a tabletop wargame's rules referee come from a stored copy of the army lists that each Claude API request reuses. The studio plans to send `inference_geo: "us"` and assumes that the stored text escapes any extra charge.

It doesn't. On Claude 4.6 and later models, US-only inference carries a 1.1x multiplier on all token pricing categories: input tokens, output tokens, prompt cache writes (storing content) and cache reads (retrieving it). With Claude Sonnet 5.6, a 5-minute cache write goes from $2.50 to $2.75 per million tokens, and a cache read from $0.10 to $0.11. Read prices differ by model, so another model starts from another figure.

If the studio picks Claude Haiku 5.5, which charges higher prices for prompts over 100,000 tokens, the 1.1x multiplier applies to those higher prices too.